CREparser Deal Review, a Claude marketplace plugin for commercial real estate screening and due diligence, lists two components under "What's included." The first is Creparser Deals, which connects to mcp.creparser.com. The second is deal-review, which reviews commercial real estate deal documents such as leases, loan agreements, rent rolls and T12 operating statements using the cre_* tools.